Extra care in cross-matter settings is what the "heightened" confidentiality level prompts, and it is one of three choices alongside standard and clean-team. A practitioner picks a level when opening a matter and also classifies the work as a PIA (processing activity), DPA review, DSAR, regulator inquiry, transfer-mechanism review, incident or other. These seven types and three levels are the options listed for the intake interview of `/privacy-legal:matter-workspace new <slug>`, part of the matter-workspace skill in the privacy-legal plugin of Anthropic's claude-for-legal repository.